A trade journalist is drafting a piece on how call-recording tools are trying to become more than digital stenographers. She needs an executive on record explaining what changed once a product could look across many conversations together.

Raphael Allstadt, co-founder and CEO of tl;dv, gives that account in the Claude case study on his company. He said the platform at first made meetings more efficient by automating follow-up resources. Incorporating Claude, he said, let tl;dv synthesize insights across multiple meetings, deliver actionable recommendations and drive tangible business outcomes for customers. His summary of the shift is quotable in full: "With Claude, our platform evolved from a meeting recap tool to a powerful intelligence engine." The journalist can attribute both the description and the quotation to Allstadt.